**Two ways to decide which agents get paused again**

How many agents you re-pause after restoring a self-hosted Claude Managed Agents database depends on when you could inspect them. With a record taken beforehand (and, on Kubernetes, refreshed right before the servers stop), you pause the recorded agents. Without one, pauses newer than the backup are invisible, so every agent is paused, archived ones too, and an unrecorded agent is released only when you are certain it wasn't paused earlier. The record comes from all pages of `GET /v1/agents?include_archived=true`, read as an administrator, keeping agents whose `status.type` is `pausing` or `paused`.